**Keeping a first preserved-thinking replay small**

A large capture directory can become an expensive test, since the Claude API bills every request replayed to `/v1/messages`. When measuring preserved thinking (the check binding thinking blocks to prior conversation on Claude Fable 5.1, Claude Sonnet 5.5 and similar models), the Python probe guards against accidents in two ways. Omitting confirmation yields only a printed plan, with no traffic at all. A cap on the number of requests or conversations bounds a trial run. In `drop_block_probe.py`, confirmation is `--yes`, and the caps are `--max-requests` and `--max-conversations`.